**Q: My agent's main model is Claude Opus 5.5. I'd like Claude Sonnet 5.6 or Haiku 5.5 to give it advice. Possible?**

Neither is accepted. With the advisor tool (beta), Claude Opus 5.5 as executor, meaning the request's top-level model, has the same nine valid advisors as Claude Opus 5.6 and Claude Opus 5:

- `claude-opus-5-6`, `claude-opus-5-5`, `claude-opus-5`
- `claude-mythos-5-2`, `claude-mythos-5-1`, `claude-mythos-5`
- `claude-fable-5-2`, `claude-fable-5-1`, `claude-fable-5`

Those three Opus versions can advise one another in any direction, so Opus 5 may advise Opus 5.5 or Opus 5.6, and the reverse works too. Every Sonnet model, every Haiku model and the Opus 4.x models (4.8, 4.7, 4.6) are excluded. Naming one in the `advisor_20260301` tool returns a `400 invalid_request_error`.